**Can I reuse one `tools` list for both my research lead and its worker to keep the code tidy?**

They're better configured differently. In a lead-and-worker research setup on Claude Managed Agents (beta), both use `agent_toolset_20260401`. The worker sets `"enabled": False` in `default_config`, which makes its `configs` an allowlist. The lead's `default_config` holds only the permission policy, and its `configs` enable `web_fetch` and `web_search` so that it can verify sources itself. In Python:

```python
worker_tools = [{
    "type": "agent_toolset_20260401",
    "default_config": {"enabled": False, "permission_policy": {"type": "auto"}},
    "configs": [{"name": n, "enabled": True}
                for n in ("read", "glob", "grep", "web_fetch", "web_search")],
}]
lead_tools = [{
    "type": "agent_toolset_20260401",
    "default_config": {"permission_policy": {"type": "auto"}},
    "configs": [{"name": n, "enabled": True} for n in ("web_fetch", "web_search")],
}]
```

Each agent runs with the tools from its own config.